**I pasted an enormous log after a slash command in Claude Code and got something about "more than 4,000,000 characters". Can I just retry?**

Change how you supply the text first. A message containing `more than 4,000,000 characters` tells you that a skill, a command, or a prompt or agent hook went over that limit and didn't run.

When long pasted arguments are the cause, do this in order:

1. Save the text to a file.
2. Run `/clear`. This step matters because the pasted text stays in the conversation otherwise.
3. Invoke the skill or command again, passing the file's path as the argument instead of its contents.